A bar tutor has a client, Simone, who drafted her own schedule with no days off and hours of flashcards, which she admits she never does. The tutor suggests rebuilding it with the `study-plan` skill from the Law Student plugin in Anthropic's claude-for-legal repository.

The skill asks about preferred study methods as a multi-select: MBE practice, essays, flashcards, outlining, drilling and re-reading. It weights the schedule toward the methods the student says they will actually do, so Simone can choose essays and drilling and get a schedule that leans that way.

Days off per week is another of its inputs. The skill's stated view is that rest days matter, that "Plans that schedule 7/7 days fail in week 3", and more broadly that "Over-ambitious plans fail." Simone runs `/law-student:study-plan --build` and answers both questions when they come up.